**Q: Dynamic workflows on Claude Platform on AWS: is the model list shorter than on the Claude API?**

It isn't. Managed Agents API support for dynamic workflows is listed as "All models" on the Claude API, on Claude Platform on AWS, and on Claude Models on Google Cloud (Anthropic managed). The three platforms share the same entry: the Managed Agents API, beta status, all models.

Dynamic workflows is the Claude Managed Agents feature through which an agent writes a workflow (a program that runs many agents and merges their results) and starts runs of it. The supported models include `claude-fable-5-2`, `claude-opus-5-6`, `claude-sonnet-5-6`, `claude-haiku-5-5` and `claude-haiku-4-5-20251001`. The feature remains in beta whichever of the three platforms and whichever model you pick.